**Dialogue: picking a launch hour**

A product manager and an engineer plan the release of their Linked billing app, which lets customers link their organizations and be billed for Claude API requests. Linked billing belongs to Claude Platform OAuth, a beta that might not suit production use and whose behavior can change. Their organization has invoiced billing: Anthropic invoices its API usage, and it doesn't buy prepaid credits.

**Manager:** We announce on Thursday. How many days should I leave for Anthropic's review?

**Engineer:** None. Anthropic doesn't review an app from an invoiced organization. When I publish, it's live, and any eligible customer can link to it.

**Manager:** So publishing on Monday to get in a queue would be a mistake.

**Engineer:** It would be a Monday launch. In the Claude Console I click **Publish app**, a dialog box opens, and I click a second button that's also labeled **Publish app**. That second click finishes the job.

**Manager:** Is anything blocking you?

**Engineer:** Client authentication. We're excused from the review, the domain proof and the homepage, but that setup has to be finished before the app can be published. I'll do it today.

**Manager:** Could our design partner link in the meantime?

**Engineer:** Only if their person is on the app's **Test users** list. Invoicing didn't take us out of testing. The approval page refuses anyone who isn't listed, and if they go back to our app, we receive `access_denied`.

**Manager:** They asked for a $500 monthly cap.

**Engineer:** Until we're live, they must set a spend cap of $50 USD or less, and Anthropic charges real money during testing. After Thursday that cap stays in place, and they can raise or remove it.